Keeping unreleased models and features out of the anthropics/claude-code-playground repository is a check contributors make before each pull request. An entry may not use such a model or feature, and it may not mention one either. Work made before a launch can still qualify once it has been re-run on the publicly available model. The requirement is the first item of the repository's pre-flight checklist, `_template/PREFLIGHT.md`.